The rollback plan for a brewery group's internal batch-notes assistant has one row left blank. The assistant runs on Claude Platform on AWS, the organization is joining a beta, and the engineer wants to write down which setting stops the activity logging that comes with it if the trial disappoints.

No such customer setting exists. The beta is Enterprise Frontier Safeguards (EFS), and accepting its terms turns on the Compliance API, which starts recording the organization's activity. In a Claude Console organization that has EFS, the customer can't turn the Compliance API off by itself. This follows from getting access alone, a step that doesn't yet turn EFS on for any workspace.

The engineer should mark that row as "not self-service." EFS access can't be undone alone either: removing the organization's access means contacting the Anthropic account team.